**Q: I spend a lot of time checking case references in briefs. Does the CourtListener plugin for Claude have anything built for that, and what are the tools called?**

It has three citation tools: `extract_citations`, `analyze_citations` and `resume_citation_analysis`. They are part of the 14 tools that the CourtListener plugin lists in the Claude marketplace. The listing says that the plugin can extract legal citations and verify them against a canonical database, and it counts citation data among the material that Claude can reach through CourtListener, the legal research platform that Free Law Project runs.